A normal ending doesn't guarantee a thinking summary in a Claude API response, so parsers and interfaces must cope with having no text to show. What decides whether the block is still valid is its signature, the encrypted full reasoning that the API uses to verify and restore it. A signed block is returned in `messages` in the usual way, as part of the assistant message, even when its `thinking` field is an empty string.